Customers of a marathon-training app occasionally see "plan not found" right after the coaching agent finishes, and a page refresh makes the plan appear. The app asks for the file once, the moment the agent goes quiet.

In Claude Managed Agents (beta), an idle session does not guarantee that its output is listed yet. Files written to `/mnt/session/outputs/` show up in the session-scoped Files API list shortly after the agent finishes writing them, sometimes a few seconds after the session goes idle. If an expected file is missing, list again after a short delay. The Python call to repeat is:

```python
files = client.beta.files.list(
    scope_id="sesn_abc123",
    betas=["managed-agents-2026-04-01"],
)
```

Once the training plan appears in that list, its upload is complete, so the app can download it.